**I'm building my first MCP host and have several servers connected. Roughly what should my tool-call handler do?**

Three things: find the right client, call the tool, and add the result to the conversation. A Model Context Protocol (MCP) host, meaning your AI application, keeps one MCP client per server, so the lookup by tool name comes first. In Python-style pseudo-code:

```python
async def handle_tool_call(conversation, tool_name, arguments):
    client = app.find_mcp_client_for_tool(tool_name)
    result = await client.call_tool(tool_name, arguments)
    conversation.add_tool_result(result.content)
```

The first line picks the client whose server offers the tool. The second awaits execution with the arguments passed in. The last puts `result.content` into the conversation so the language model can see it. Treat this as a pattern and not as runnable code: `app` and `conversation` stand for your own application's objects.